**Citation guide: the qualifiers that belong with three Anthropic results**

Anyone quoting these Claude measurements in a proposal or report should carry the conditions along with the number.

**Physics scores.** Anthropic's internal physics set holds 70 research-level problems adapted from the public CritPt benchmark. Expert reviewers corrected the statements, the reference solutions are not public, and Claude Opus 4.6 grades each answer with partial credit. Quote the scores to compare configurations within the set, and never set them beside published CritPt results.

**"Pass rate held."** This describes the first search that Anthropic ran with `hillclimb`, the Claude API skill's configuration-search command, on tau2-bench retail on September 6, 2026. The start was Claude Opus 5 at default effort, with 76.0% passed on 57 held-out tasks. The winner was Claude Sonnet 5 at `low` effort plus one prompt edit, with 74.3% on three fresh runs. State three things alongside it:

- The margin inside the pre-set 2-point band was 0.14 of a task.
- The result was under the floor of 43 of 57 that the search had registered.
- Consistency worsened: 42 to 46 passes over five runs, against 43 to 44 at the start.

**"$1,350 to $470 a month."** The figure is approximate, in USD, and multiplies the agent's token cost per task, $0.135 before that search and $0.047 after, by 10,000 conversations. It counts the agent's tokens only. The per-task costs reported for the same search, $0.142 and $0.055 USD, are higher because they include the simulated user's tokens. Finding the saving cost $179 USD in evaluation runs plus $228 USD in the search's own tokens. Say also that Claude Opus 5 and Claude Sonnet 5 are earlier models.